**When I'm comparing lots of latency changes for my Claude API app on an eval, can't I just run everything and decide afterwards what counts as a win?**

No. In a measured latency search, where many changes to a Claude workload are weighed against each other on an eval, the decision rules and the plan go into the report file before the first comparison runs. The same order applies between stages: record one stage's results before you read those of the next. The purpose is to make sure that no rule gets picked after its result is known. You can still change a rule later, but the reason for the change has to be written beside it.